When two reports exist for a single production day, the meeting ends up arguing over which is correct. Repeat runs are expected all the same: an export may arrive late, or people may not trust the first result. To keep one report per day, the Claude for Manufacturing plugin from Anthropic has a re-run overwrite that day's morning report instead of adding another. Its scheduling document calls this property idempotence and lists it among the requirements for running unattended.